When a Claude Code task on a Linux dev box stops as soon as Claude Desktop's SSH connection closes, the machine may be ending your processes at that point. The person to consult is the machine's administrator, who can exempt your user. Ask whether the setting applies to your account and has the value `yes`; the setting to name is systemd-logind's `KillUserProcesses`. This check matters for any SSH session task that you plan to leave running.